Avoiding divergence from `server.json` is a design constraint on the document format being defined for Model Context Protocol (MCP) server discovery. The new format should track a subset of `server.json` as closely as it can, and working with the Registry Working Group on this point is required. The format in question is the MCP Server Card, defined by the Server Card Working Group.